A project-management app lets teams attach meeting notes, data exports, spreadsheets and Word files, and the developer wants Claude to answer questions about all of them. Her workaround prints every attachment to PDF first, which is more conversion than necessary.

On the Claude API, a `document` content block can take plain text files directly. Files such as .txt, .csv and .md are uploaded to the Files API with the MIME type `text/plain`, then referenced in the block by their `file_id`, the identifier of the uploaded file.

Binary formats are different. Files such as .xlsx and .docx are not supported in document blocks, so they have to be converted to text or PDF before Claude receives them. Her pipeline can send the Markdown notes and CSV exports without conversion and keep the conversion step for spreadsheets and Word documents.